**Env vars for Workload Identity Federation with the Anthropic Python SDK? I don't want IDs in source code.**

Build the client with no arguments, which is the recommended pattern for production workloads:

```python
from anthropic import Anthropic

client = Anthropic()
```

The SDK then resolves credentials from environment variables or the active profile. To federate, meaning to exchange your identity provider's JWT for a short-lived Claude API token, ship one container image everywhere and inject these five variables per environment:

- `ANTHROPIC_FEDERATION_RULE_ID`
- `ANTHROPIC_ORGANIZATION_ID`
- `ANTHROPIC_SERVICE_ACCOUNT_ID`
- `ANTHROPIC_WORKSPACE_ID`
- `ANTHROPIC_IDENTITY_TOKEN_FILE`

Unset `ANTHROPIC_API_KEY`, since a leftover key silently overrides federation. The CLI command `ant auth status` reports which credential source won.